**Why compaction in Claude Desktop needs an unbuffered gateway**

Compacting a long conversation in third-party (3P) Claude Desktop means sending a summary request with the entire conversation inside it. During the time the provider spends processing that request, there may be nothing on the connection except one kind of event. That event is the provider's SSE `ping`. For this reason the LLM gateway has to stream responses without buffering them, pings included. Auto mode verdicts depend on the same streaming requirement.